**What exactly is inside one of these I420 frames that Zoom's Windows SDK hands me?**

The Zoom Windows Meeting SDK delivers raw video in YUV420, also called I420, which splits each image into three separate planes. The Y plane is luma, meaning brightness, and it is stored at full resolution. The U plane (Cb, blue-difference) and the V plane (Cr, red-difference) carry the color information, and each is stored at quarter resolution. So a frame is one full-size brightness plane plus two smaller color planes. The raw video capture guide in the Zoom plugin for Claude (in the `anthropics/knowledge-work-plugins` repository) describes the format this way.